In the Anthropic Python SDK, `client.organization.plugins.list()` is the method for listing plugins with the Plugins API, a Claude Enterprise feature that needs an Enterprise Admin API key with `read:plugins`. The object it returns can be looped over directly, and the loop fetches further pages automatically as they are needed. Here it is restricted to organization-owned plugins:

```python
import anthropic

client = anthropic.Anthropic()

plugins = client.organization.plugins.list(owner_type="organization", limit=20)

for plugin in plugins:
    print(f"{plugin.id}: {plugin.name}")
```